Keeping all work in a single region takes more than having users pick a regional model. From version 20.10192.0, Claude Desktop on third-party (3P) can switch models without a prompt, and some switches cross regions: a removed model can be replaced by one in the first entry's region, the default model serves as a last resort wherever it runs, and `global.anthropic.` work can go to any listed ID. The administrator prevents this by putting only that region's model IDs, such as those starting with `eu.anthropic.`, in `inferenceModels`.